The registrar's office at a community college needs a screen listing course enrollments in rows and columns, and the records already sit behind EF Core in a Blazor Server app. Developer Adaeze asks which part of the DevExpress Blazor Components plugin for Claude fits. The answer is devexpress-blazor-grid. This skill builds and configures the DevExpress Blazor Grid, the component named DxGrid, which the listing calls a full-featured data grid for Blazor Server, WebAssembly and Hybrid apps. It is meant for binding tabular data from sources such as IEnumerable, IQueryable and EF Core. Adaeze's setup matches on both counts, since Blazor Server is one of the supported app types and EF Core is one of the named data sources.